# Decision guide: Link in Claude Duet or the Stripe connector?

Two Stripe-related features are easy to confuse. Link is Stripe's digital wallet, which Claude Duet can use to pay for purchases that you approve. The Stripe connector is a different feature that lets Claude work inside your Stripe account. Each is connected separately, and neither depends on the other.

**You want Claude to check for unpaid invoices in your Stripe account.** Choose the Stripe connector. Link's job is paying for purchases, and you don't need it for this task.

**You want an item bought and paid for after you approve it.** Choose Link in Claude Duet. The Stripe connector isn't required.

**You want both kinds of help.** Connect each one on its own, since setting up one doesn't set up the other.

Before settling on Link, check these conditions:

- **Product.** Link works only in Claude Duet. For now it isn't available in Claude, Cowork, or Claude Code.
- **Plan and country.** Claude Duet is a research preview for Pro and Max plans in the US.
- **Payment method.** A US payment method is required.
- **Type of payment.** Claude Duet can't make recurring payments with Link, so Link doesn't fit a charge that is meant to repeat automatically.
- **The store.** Some sites can block Claude Duet from paying, and a business may decline or block checkout even after you approve the Spend Request, which is the payment approval you give in Link. When a site blocks Claude Duet, you may need to finish the purchase yourself.